**A weekly Slack summary that can be compared week to week**

A recurring summary is easier to compare over time when each edition has the same parts. Claude Tag produces that consistency when the request states when to post and what to include, as in `@Claude every Friday at 3pm, post a summary of this week's requests: how many, top themes, and anything still unrouted.` Here Friday at 3pm is the schedule, and the count, themes and unrouted items are the contents. A scheduled job of this kind, run by Claude in the channel, is called a routine.